**A valid token that the rule still refuses**

The deploy job for a chess-coaching site holds a fresh, correctly signed JWT, yet exchanging it for a Claude API token yields `401 authentication_error`. The token's subject begins `repo:Chess-Lab/`, while the access rule was typed as `repo:chess-lab/*`.

In Workload Identity Federation, passing verification is not enough. The claims must also satisfy the federation rule's `match` block, or the exchange is denied with this 401. Decode the token and check each claim against the rule:

```bash
jq -rR 'split(".")[1] | gsub("-";"+") | gsub("_";"/") | @base64d | fromjson' <<< "$JWT"
```

Two matchers are stricter than they may appear. `subject_prefix` is case-sensitive, which explains this failure, so the rule needs `repo:Chess-Lab/*`. `audience` needs an exact match: when `aud` is an array, one element must equal the rule's string exactly.